**When remote policy may not reach a Claude Code machine**

Top rank doesn't guarantee that remote managed settings apply on a given developer's machine, because Claude Code may skip that source. The way to find out is to check the fetch outcome on an actual machine. That check matters for the remote source, which covers server-managed settings from claude.ai and settings from a Claude apps gateway, whenever the organization has set a provider or has set `ANTHROPIC_BASE_URL`.